**Is 128K output a hard ceiling for every Claude model in every API, or just a Claude Fable 5.1 thing?**

The 128K max output listed for Claude Fable 5.1 is the limit on the synchronous Messages API. A higher limit exists on the Message Batches API, in beta and for certain models only. With the `output-300k-2026-03-24` beta header, these models support up to 300k output tokens:

- Claude Opus 4.6, Opus 4.7, Opus 4.8, Opus 5 and Opus 5.5
- Claude Sonnet 4.6, Sonnet 5 and Sonnet 5.5
- Claude Haiku 5.5

Claude Fable 5.1 is not on that list, and neither are Claude Fable 5.2, Claude Opus 5.6 or Claude Sonnet 5.6, so being a newer model doesn't imply support. Plan around 128K for Claude Fable 5.1.